# Review: a proposed label set for an MCP SDK repository

A contributor to a Model Context Protocol (MCP) SDK repository proposed the following triage notes. The review compares them with the labels that the MCP SDK tier rules require.

```text
Status (apply all that fit):
  needs-confirmation
  needs-repro
  ready
  good first issue
  help wanted      (easy tasks for new people)

Priority (required on every issue):
  P0, P1, P2
```

**Comment 1: names.** Three status names differ from the required ones. Every SDK repository uses the same exact names, which are `needs confirmation`, `needs repro`, `ready for work`, `good first issue` and `help wanted`. Please remove the hyphens and restore the full name `ready for work`.

**Comment 2: how many.** "Apply all that fit" is wrong for status. Each issue gets one status label picked from the five.

**Comment 3: audience.** The note beside `help wanted` describes the other contributor label. Work suited to newcomers is what `good first issue` marks. The `help wanted` label welcomes contributions from people who already know the codebase.

**Comment 4: priority is conditional.** A priority label is applied only if the issue is actionable, so it cannot be required on every issue.

**Comment 5: missing level.** There are four priority labels, and `P3` is absent. It covers nice-to-haves and rare edge cases.

The corrected notes read:

```text
Status (pick one):
  needs confirmation
  needs repro
  ready for work
  good first issue
  help wanted

Priority (only if actionable):
  P0, P1, P2, P3
```